**What a client must include when asking an MCP server for a prompt**

A request for a prompt has to say which prompt or prompt template it wants, and it has to carry request metadata. In Model Context Protocol (MCP) version 2026-07-28, those two needs are met by the required `name` string and the required `_meta` object of type `RequestMetaObject`. A client may leave out `arguments`, `inputResponses` and `requestState`. Together these five fields make up `GetPromptRequestParams`, the `params` type of the `prompts/get` method.

```ts
interface GetPromptRequestParams {
  _meta: RequestMetaObject;
  inputResponses?: InputResponses;
  requestState?: string;
  name: string;
  arguments?: { [key: string]: string };
}
```